At a fitness-coaching app, a Terraform loop adds everyone on the staff list to a new workspace. It works for most people, but the API rejects the entries for the CTO, who is an organization admin, and for the finance manager, who is a billing member.

The `anthropic_workspace_member` resource in the Anthropic Terraform provider is meant for people with an organization role such as user or developer. Organization admins and billing members hold a role in every workspace already. The API refuses to add them to a workspace, and it refuses to remove them from one.

The fix is to leave admins and billing members out of the list that feeds the resource. Neither person loses anything, since each already has a role in the new workspace.